**`compliance_review_item`: one flagged message and its sender**

`compliance_review_item` is the object type that the Safety Cases API (beta, part of the Compliance API) returns for a flagged message listed in a Safety Case from Anthropic. Its two main parts are `details.content`, with the stored request and response, and `actor`, with the sender that Anthropic recorded. The other fields add context: `item_id`, `organization_id`, `workspace_id` and `user_profile_id` are identifiers, `created_at` and `content_expires_at` are timestamps, and `read_reason` is a typed object such as `{ "type": "safeguards_review" }`.